**"Static first, dynamic last" and "messages for updates"**

"Static first, dynamic last" and "messages for updates" are two principles for maximizing prompt cache hits, listed in Anthropic's April 2, 2026 article on agent harness design. The first says to order requests to Claude so that stable content, such as the system prompt and tools, comes first. The second says that updates should be delivered by appending a `<system-reminder>` in messages instead of editing the prompt.